**Q: What details should a citation contain under the enterprise-search plugin's rules?**

The knowledge-synthesis skill in Anthropic's enterprise-search plugin, from the anthropics/knowledge-work-plugins repository, tells Claude always to name the type of source, such as ~~chat, ~~email or ~~cloud storage (placeholders for connected tools). A citation also includes the specific location (channel, folder or thread) and the date or relative time. The author is added when relevant, and document or thread titles when available. Three tool types have their own rule: note the channel name for ~~chat, the subject line and sender for ~~email, and the document title for ~~cloud storage. One example from the skill:

```
- ~~email: "API Decision" from Sarah Chen (Jan 15) — formal confirmation
```